**Session `budget` with dynamic workflows**

The `budget` argument of `sessions.create()` sets a cost limit on a Claude Managed Agents (beta) session. A session needs one when its agent has dynamic workflows enabled, because a workflow run involves many agents and every one of them uses tokens. In this Python example, `orchestrator` is an agent with workflows on and `env` is its environment. The amount is in cents, so `"2500"` is $25.

```python
session = client.beta.sessions.create(
    agent=orchestrator.id, environment_id=env.id, async_tools={"type": "enabled"},
    budget={"type": "limit", "max_list_cost": {"amount": "2500", "currency": "USD"}},
)
```